`actor.email` and `summaries` no longer appear in Claude Enterprise Analytics API responses on API version `2026-10-21`, which newer Anthropic SDK and `ant` CLI releases send by default. Their absence produces no error. In per-user usage and cost reports, `actor.email_address` takes over from `actor.email`. In activity summaries, the contents previously found under `summaries` are returned under `data`.